`multiagent` is the optional multiagent orchestration configuration of `anthropic_beta_bedrock_agent`, the Anthropic Terraform provider resource that manages a Claude Managed Agents agent on Amazon Bedrock. The only type that Amazon Bedrock supports for it is `coordinator`. A request that uses any other type fails with a 400 error.

```terraform
multiagent = { coordinator = { agents = [{ self = {} }] } }
```